Several people have edited the deployment config for a museum's Claude Enterprise MCP tunnel since launch. The developer about to replace the certificate authority (CA) that setup created wants to know which values to verify first, and to correct any that differ.

On Helm, look in `values.yaml`, or in the Application if you use Argo CD:

- `tunnel.domain` has a value.
- `certificates` contains `setupTokenSecret` and nothing else, and it names the `tunnel-setup` Secret.
- `setup.skip` is not `true`.

On Docker Compose, compare the `setup` service and `.env` with the reference deployment. They must match, with three allowed differences: your own values, forward proxy lines, and a `COMPOSE_PROJECT_NAME` line.

The museum's developer runs Helm and finds `setup.skip` set to `true`, so he fixes that value before starting the replacement steps.